**Code review: an `extraKnownMarketplaces` entry for Claude Code**

`extraKnownMarketplaces` is the Claude Code setting that registers plugin marketplaces. It maps each marketplace name to an object containing `source`. A teammate proposed this entry:

```json
{
  "extraKnownMarketplaces": {
    "your-marketplace": {
      "source": {
        "source": "github",
        "repo": "your-org/*",
        "skipLfs": true
      }
    }
  }
}
```

**Blocking: `"repo": "your-org/*"`.** In this setting `repo` has to name a single repository. Claude Code reads the wildcard literally and the clone fails. The CLI won't help either, because `claude plugin marketplace add` rejects `owner/*` as not a valid `owner/repo` shorthand. The wildcard belongs in the administrator's policy lists, `strictKnownMarketplaces` and `blockedMarketplaces`, where it matches all repositories under exactly that GitHub owner on Claude Code v2.1.223 or later.

**Remove: `skipLfs`.** Claude Code accepts the field on `github` and `git` sources, but it changes nothing.

**Optional: `sparsePaths`.** If the goal was to check out only part of the repository, `sparsePaths` takes an array of directories for a sparse checkout, for instance `[".claude-plugin", "plugins"]`. The `--sparse` flag of `claude plugin marketplace add` sets the same field.

The nesting in the proposal is right. Here is a valid entry with the same shape, which registers a marketplace from one git repository at its `main` branch:

```json
{
  "extraKnownMarketplaces": {
    "your-marketplace": {
      "source": {
        "source": "git",
        "url": "https://git.example.com/your-org/your-marketplace.git",
        "ref": "main"
      }
    }
  }
}
```